During code review of a Claude Managed Agents (beta) download routine, look at what feeds the output path. A path containing `f.filename`, where `f` is an entry from `client.beta.files.list`, has to be changed, because that value is untrusted. It may appear in a log line, but not in a path. The TypeScript fix saves under `f.id` in a folder named for the session:

```typescript
const outDir = `session_files/${session.id}`;
fs.mkdirSync(outDir, { recursive: true });

const outPath = `${outDir}/${f.id}`;
fs.writeFileSync(outPath, buffer); // buffer holds the downloaded bytes
console.log(`Saved ${f.filename} to ${outPath}`);
```